**Q: I accidentally typed `/plugins` in Claude Code and a panel opened anyway. Later I tried `/marketplace` and got what looked like the same thing. Are these separate features I should learn?**

There's only one panel to learn. Inside a Claude Code session, `/plugins` and `/marketplace` both open the same interactive panel that `/plugin` opens, so neither spelling was a mistake. Use whichever you remember.

All three are for typing in a running session. If you're at a shell prompt, run `claude` first to start Claude Code, and then enter `/plugin`, `/plugins` or `/marketplace` at the Claude Code prompt.